**Q: Acme just sent back their consent form. How do I record that on the closing checklist in the corporate-legal plugin?**

Use the status update mode (Mode 3) of the closing-checklist skill, part of the corporate-legal plugin in Anthropic's claude-for-legal repository. Run the command and follow it with the item's ID and the new status:

```
/corporate-legal:closing-checklist
CP-002: Acme responded, consent form attached, needs countersignature
```

Here `CP-002` is the ID of a condition precedent on the deal's checklist, the Acme Corp consent to assignment. The skill tells Claude to find that item, update its status, and update the last-updated date. An update can come from you or from the dataroom-watcher agent, which checks the checklist daily.